Replies that exceed what a product is meant to allow are something a Claude Platform builder should watch for, and repeated attempts to bypass the restriction call for throttling or blocking the people making them. Both actions make up "monitor the limit," a guardrail for keeping an offering non-promptable. That status requires product-enforced limits on what end customers can send, what they can see, or both.